**Too different from the original, or unacceptable to the new model**

A retry body can miss a Claude fallback credit (beta) in two editable ways. It may hold settings that the fallback model won't take, in which case `remove_to_redeem` names what to delete and the reason is `variant_fields_present`. Or it may have drifted from the refused request, for example through an altered `system` prompt, a changed beta or an added assistant message. Putting back what changed, or dropping that message, fixes this, and the reason is `body_mismatch`. Either edit must be resent within 5 minutes of the refusal.